**Is editing the top-level system prompt the only way to change instructions midway?**

*I've always re-rendered `system` and updated `tools` between Claude API calls. Is there anything else?*

Yes. The Claude API has mid-conversation system messages and tool changes. The names involved are `role: "system"` messages, `clear_at`, and `tool_addition` / `tool_removal`.

This matters on models with preserved thinking, such as Claude Fable 5.2, where each `thinking` block's `signature` records the top-level `system` prompt, the set of `tools` and all earlier messages. A re-rendered system prompt or a growing tool list counts as an edit, which loses later reasoning or fails the request. Usage details for these identifiers are at `https://platform.claude.com/docs/en/build-with-claude/mid-conversation-system-messages`.